**When the Pro, Max, or Ultra account isn't offered in Claude Code**

A subscriber may open Claude Code, the terminal coding tool, and find no option to sign in with the Pro, Max, or Ultra account they want to use. The remedy is to update Claude Code. Before updating, end the active session fully with the `/logout` command; then run `claude update`. A complete terminal restart must follow, because the change takes effect only after it. Once the terminal is open again, running `claude` lets the subscriber pick the correct account.